`PROGRESS.md` is the handoff note from the previous session under the conventions of the example CLAUDE.md in Anthropic's repository anthropics/cwc-long-running-agents. That CLAUDE.md, a project file for a long-running Claude Code agent, tells Claude to read the note before doing anything else. If `PROGRESS.md` doesn't exist yet, Claude is to create it right away with four sections and leave them empty:

```markdown
## Done

## In progress

## Next

## Notes
```